A data analyst at a furniture retailer kept a small home-made plugin in her skills folder, complete with a hook and a server. After an app update it stopped running, and `/plugin-authoring` stopped too, though her ordinary skills still work.

Her organization has `userPluginMarketplacesEnabled` turned off in its managed configuration for Claude Desktop, and a breaking change in v6.28899.2 (2026-11-19) widened what that setting covers. From that release, turning it off usually also stopped plugins kept in skills folders, together with their hooks and servers, and stopped `/plugin-authoring`. Plain skills still load, which explains why only part of her folder went quiet.

Nothing in her files is necessarily broken, and the setting is one to raise with her administrator. Administrators who keep the key off should expect that plugins stored in skills folders will usually not run, while plain skills in those folders continue to load.